A date shown on a court docket may not be the date on which the clerk actually docketed service. Local rules also change over time, and a judge can override a default by individual order. More broadly, deadline rules differ by jurisdiction, court, judge and local rule, and standing orders or case-specific case management orders can alter them. These cautions come from the README of `docket-watcher`, the Claude Managed Agent template for monitoring court dockets in Anthropic's anthropics/claude-for-legal repository.